A stable feature called through a method path containing `beta` can look like a mistake in Python code review, but it is correct when the goal is finding out why Claude's prompt cache missed. With the Anthropic Python SDK, streamed turns use `client.beta.messages.stream(...)` and non-streamed turns use `client.beta.messages.create(...)`, each taking a `diagnostics` argument. That argument opts the request in to cache diagnostics, which is stable on the Claude API.

```python
client = anthropic.Anthropic()

with client.beta.messages.stream(
    model="claude-opus-5-6",
    max_tokens=1024,
    cache_control={"type": "ephemeral"},
    system="You review long design proposals. <document>...</document>",
    messages=[{"role": "user", "content": "List the open questions."}],
    diagnostics={"previous_message_id": None},
) as stream:
    for text in stream.text_stream:
        print(text, end="", flush=True)
```